Most Claude calls in a car-rental company's Java backend are fine as they are, but one of them, the road-trip itinerary writer, does slow map rendering for every piece of text. The developer wants that work on threads of their own choosing, with everything else left alone.

By default, async streaming in the Anthropic Java SDK runs on a cached thread pool `Executor` that is dedicated to each client, which is how it streams without blocking the current thread. A single stream can use a different executor, passed as the second argument of `subscribe()`:

```java
import java.util.concurrent.Executor;
import java.util.concurrent.Executors;

Executor executor = Executors.newFixedThreadPool(4);
client.async().messages().createStreaming(params).subscribe(
    chunk -> IO.println(chunk), executor
);
```

To change the executor for the whole client instead, use the builder's `streamHandlerExecutor` method.